When an analytics eval's expected answer comes from live data, it becomes outdated as soon as that number changes. A snapshot date on each eval, a stable fact table to write it against, or a grader that assesses the agent's query rather than the resulting figure will each prevent this. Connecting the suite to CI adds another safeguard, because any PR that touches a dependency triggers the affected evals again. Anthropic's data team gave this advice on June 3, 2026 under the heading "Anchor ground truth so it can't drift."